**Which models can nested `claude -p` calls use on a Claude Code self-hosted runner?**

*Our hosts already restrict models through `availableModels`, so nested calls are covered by that, right?*

No, the runner doesn't check nested calls against the host's `availableModels` setting. With `--nested-model-access` (Claude Code v2.1.327 or later), which lets commands in a session run `claude -p` as the session's owner, each call's model is checked against `--nested-model-allow <models>`. That flag is unset by default and required whenever nested access is on.

Its value is a comma-separated set of model IDs that calls are forwarded to. You can repeat the flag, and an ID ending in `*` matches a prefix. The paired environment variable is `SELF_HOSTED_RUNNER_NESTED_MODEL_ALLOW`. Self-hosted environments, which run Claude Code cloud sessions on your hosts, are in public beta on Team and Enterprise plans.